**Turning "in 2 weeks" into a timestamp**

Phrases like "tomorrow at 9am" or "in 2 weeks" are enough to book a single future cloud run from a Claude Code CLI session. Claude resolves the wording against the present moment and confirms the exact date and time before the task is saved. What gets created is a one-off cloud scheduled task (formerly a routine, a research preview feature), and the command that accepts such phrases is `/schedule`:

```text
/schedule in 2 weeks, open a cleanup PR that removes the feature flag
```